One freelancer, two clients: a dog-grooming booking service and a chess-lesson site. Both use Claude, and both have asked her to put a workspace under an encryption key that they control. She hopes to write one runbook and use it twice.

The feature is customer-managed encryption keys (CMEK), and she should first look at each client's Claude Console sidebar for the label **Account managed by AWS**.

The grooming service's sidebar shows it, so that client follows the procedure for Claude Platform on AWS: create an AWS KMS key in the client's own AWS account, then attach it to a workspace. The chess site's sidebar has no such label, so its setup follows "Set up CMEK with AWS KMS" instead. Both procedures have AWS in their titles, which makes the sidebar label the thing to check before she starts.